A student writing his first Model Context Protocol (MCP) client copies a short example request for listing a server's prompt templates. It holds only `jsonrpc`, `id`, `method` and a cursor, and he plans to send it unchanged.

That request is incomplete. Under MCP specification version 2026-07-28, every request MUST include the required fields of `_meta`, the request metadata. The rule covers `prompts/list`, which lists a server's prompts, and `prompts/get`, which retrieves one prompt. The specification's example requests for prompts leave `_meta` out purely for brevity. The `_meta` request metadata comprises these keys:

```
io.modelcontextprotocol/protocolVersion
io.modelcontextprotocol/clientInfo
io.modelcontextprotocol/clientCapabilities
```

His client therefore needs to add the required `_meta` fields to each request that it sends, not only to the first one.